**Restricting Claude Code's claude.ai logins to one organization**

A Claude for Teams or Enterprise administrator can require that the claude.ai accounts used in Claude Code belong to the company's own Anthropic organization. The first item needed is the organization ID, displayed in claude.ai admin settings at claude.ai/admin-settings/organization. That ID becomes the value of `forceLoginOrgUUID` in managed settings. A second key goes beside it: `forceLoginMethod`, whose value `"claudeai"` points developers to signing in with claude.ai.

```json
{
  "forceLoginOrgUUID": ["xxxxxxxx-xxxx-xxxx-xxxx-xxxxxxxxxxxx"],
  "forceLoginMethod": "claudeai"
}
```